**Getting back a Claude tab closed by accident in VS Code**

Closing a Claude Code session tab in VS Code by mistake can be undone from the keyboard: press `Cmd+Shift+T` (Mac) or `Ctrl+Shift+T` (Windows/Linux). The result depends on which tab was closed most recently. A Claude session tab comes back if that was the last one, but when a file tab was last, the file is what reopens. The Claude Code extension calls this command Reopen Closed Session.